The `matter-briefing` skill in the litigation-legal plugin of Anthropic's claude-for-legal repository closes each briefing with a next-steps decision tree, following the `## Outputs` section of the plugin's CLAUDE.md. There are five default branches: draft the X, escalate, get more facts, watch and wait, and something else. The skill calls them "a starting point, not a lock-in" and tells Claude to customize the options to the briefing just produced. The lawyer picks among them.